The `resolver` is the Write-holder of the GL Reconciler managed-agent template in Anthropic's anthropics/financial-services repository, meaning it is the tier that has the ability to write files. Its tools are `Read`, `Write` and `Edit`, and it has no connectors. The `resolver` writes the exception report to `./out/`, and it never opens a file authored by an outsider, such as a counterparty or custodian statement.